**Why the server can refuse a retry after a disconnect**

Losing a stream doesn't tell you how far the server got: it might have been writing the reply, or finished and stored it. On a Claude API message thread (beta), try the same continue request again, which the SDK thread helper won't do for you. Requests with a strict tool or JSON output format are the exception and need a new thread. If the retry is rejected, replaying your exact full conversation with `"thread": {"type": "create"}` is safe. The rejections that call for this replay are `thread_continue_in_flight` and `thread_already_continued`.